`claude_artifact_sent_to_partner`, with the object name `ClaudeArtifactSentToPartner`, is an activity in Anthropic's Compliance API feed (`GET /v1/compliance/activities`). It records that a member sent an export of a Claude artifact to a partner application by using "Send to …" on the artifact. Specifically, a file exported from the artifact was made available over a temporary link for the chosen partner to fetch. A partner here means a third-party application listed in Claude's connector directory.